**Q: Surely the agent reads the script's output first and my `system.message` second, since I send the message along with the call's result?**

That order isn't guaranteed. In Claude Managed Agents sessions with async tools (beta, header `managed-agents-2026-04-01`), a `system.message` that you send with a call's result can take effect before the agent reads the output of the script. Sending the two together doesn't hold the message back until the output has been read.

Write such a message so that it makes sense at either point. An instruction like "fix the failures you just saw" depends on output that the agent may not have read yet, while "when the test script reports failures, fix them" works in both orders.